**I administer Claude Tag for my organization and the settings look rearranged. Where does Claude's access live now, and did repository search change too?**

According to the Claude Code 2.1.302 changelog, Claude Tag admin settings were changed to organize Claude's access into four tabs: Bundles, Connectors, Skills and plugins, and Channels.

Repository search in those same admin settings was improved in that release as well. The changelog says it covers up to 100 connected GitHub accounts, and that it finds private repositories past the first 5,000 of a GitHub App install. The second point matters if a single GitHub App install in your organization spans more than 5,000 repositories and you are searching for a private one.